**How do I hand work to an AI coworker in Ambiguous?**

The Ambiguous listing in the Claude marketplace names four ways. You can send the AI coworker an email, message it in chat, assign it a task, or @mention it in a comment. An AI coworker is Ambiguous's term for an agent that has its own identity in the workspace and uses the same apps and data as the human members of the team. Email, chat, tasks and comment mentions are therefore all available as channels for reaching it, within the workspace that Ambiguous describes as built for human-AI collaboration.